Leaving the rest of an AWS account untouched is a property of how the Claude apps gateway's example Terraform module for ECS Fargate grants permissions: its inline policies are scoped only to the roles it creates. Calling Anthropic models on Bedrock is allowed, by model ARN, for one role. Reading three specific secrets by ARN through `secretsmanager:GetSecretValue`, plus the AWS-managed ECS execution policy, is allowed for the other. In the anthropics/claude-code module these are the task role and the execution role, respectively.